**Q: My impression is that the PopHIVE plugin for Claude is basically a tracker for flu and COVID. Am I right that it only does respiratory illness?**

No, respiratory illness is one of four areas. PopHIVE, which supplies US public health surveillance data from the Yale School of Public Health, takes questions on these topics:

- **Respiratory disease activity:** RSV, flu, COVID and measles.
- **Chronic disease prevalence:** diabetes and obesity.
- **Injury trends:** overdose, firearm and heat illness.
- **Childhood vaccination coverage.**

The geographic scope is US states and counties. A question about obesity prevalence or overdose trends therefore fits the plugin just as a question about flu activity does.